**My channel server is already listed in `.mcp.json`. Shouldn't it push messages into Claude Code by itself?**

It won't. A channel is an MCP server that pushes events into a running Claude Code session, and an entry in `.mcp.json` isn't enough to let it do that. You have to opt the server in for each session with the `--channels` flag, for example:

```bash
claude --channels plugin:imessage@claude-plugins-official
```

This per-session step applies on every plan and with every authentication method. Even where channels are permitted by default or an admin has enabled them for the organization, no channel runs until a user passes the flag. Channels are in research preview, so the flag syntax may change.